# Exercise: predict whether the Anthropic Java SDK tries again

For each outcome below, decide what a default client of the Anthropic Java SDK does after its first request to the Claude API fails. The default allowance is two retries, so one method call produces three attempts at most.

| First outcome | What the SDK does |
|---|---|
| The connection cannot be established | Retries |
| The request times out | Retries |
| 408 Request Timeout | Retries |
| 409 Conflict | Retries |
| 429 Too Many Requests with `retry-after` | Waits as long as the header says, then retries |
| 503 with no special headers | Retries after a short exponential backoff |
| 500 with `x-should-retry: false` | Does not retry |
| 404 with no special headers | Does not retry |
| 404 with `x-should-retry: true` | Retries |

Three rules produce these answers. First, the automatically retried failures are connection errors, timeouts, 408, 409, 429 and the 5xx server errors, which leaves a plain 404 out. Second, an `x-should-retry` header, whose value is `true` or `false`, takes priority over the status code in both directions. Third, `retry-after` controls the pause between attempts, and exponential backoff (a wait that grows from one attempt to the next) applies when that header is missing.

As a final question, how would an application allow four retries? It calls `maxRetries` while building the client:

```java
import com.anthropic.client.AnthropicClient;
import com.anthropic.client.okhttp.AnthropicOkHttpClient;

AnthropicClient client = AnthropicOkHttpClient.builder()
    .fromEnv()
    .maxRetries(4)
    .build();
```